**Worked example: arriving late to a Zoom Video SDK session**

Suppose a participant opens a web app built on the Session Join Pattern from the Zoom plugin, a partner-built Claude plugin in Anthropic's knowledge-work-plugins repository. Two people are already in the session, one with video on and one with video off.

After starting its own media, the app handles this mid-session join:

```javascript
await new Promise(resolve => setTimeout(resolve, 500));

const users = client.getAllUser();
const currentUserId = client.getCurrentUserInfo().userId;

for (const user of users) {
  if (user.bVideoOn && user.userId !== currentUserId) {
    const element = await stream.attachVideo(user.userId, VideoQuality.Video_360P);
    document.getElementById(`video-${user.userId}`)?.appendChild(element);
  }
}
```

The 500 ms delay gives all participants time to load. Only the person whose `bVideoOn` is true gets attached, and the newcomer's own ID is excluded.

During the conversation, an `active-speaker` event brings an array. If it holds anything, the app logs `payload[0].userId`. A `current-audio-change` event is logged with its `action` and `type`.

Should `connection-change` report the state `'Reconnecting'`, the app logs the attempt along with the payload's `reason`. A state of `'Closed'` makes it log the reason and clean up.

To go, the participant triggers `await client.leave(end)` with the example's default of `false`, which leaves the session without ending it. Only the host can pass `true` to end it for all participants. The cleanup that follows is the same function used for `'Closed'`: it sets `stream` to null and carries a reminder to remove event listeners and clear the UI.